A lawyer with no written review protocol, chronology format or privilege-log format to hand over is asked for the details one at a time. Claude wants to know whether the team uses Everlaw, Relativity, DISCO or Aurora for eDiscovery, which coding categories apply, who makes privilege calls, how the privilege log is laid out, and which custodians and date range matter. It then offers to turn the protocol and log format into a standalone reference that a review team can be given. This is Part D of the firm-associate path in the `/cold-start-interview` skill of Anthropic's claude-for-legal litigation-legal plugin.